# Code review: a data residency update that contradicts itself

A teammate submitted this curl call to the Claude API's Update Workspace endpoint:

```bash
curl https://api.anthropic.com/v1/organizations/workspaces/$WORKSPACE_ID \
    -H 'Content-Type: application/json' \
    -H 'anthropic-version: 2026-10-21' \
    -H "Authorization: Bearer $ANTHROPIC_API_KEY" \
    -d '{
          "data_residency": {
            "allowed_inference_geos": ["us"],
            "default_inference_geo": "global"
          },
          "tags": {"anthropic-team": "platform"}
        }'
```

**The URL and headers are correct.** The Workspace ID sits in the path, the body is JSON, and the API key travels as a bearer token in `Authorization`.

**The default geo is outside the allowed list.** `allowed_inference_geos` sets which inference geos the Workspace permits. `default_inference_geo`, which is `"global"` or `"us"`, is the one applied when requests omit the parameter. The default must be a member of the allowed list, and `"global"` is not in `["us"]`. The only exception is when `allowed_inference_geos` is `"unrestricted"`, the value that allows all geos. Three fixes are possible: change the default to `"us"`, widen the list to `["global", "us"]`, or replace the list with the string `"unrestricted"`.

**The tag key uses a forbidden prefix.** Tags are user-defined string key-value pairs, but their keys may not begin with `anthropic`, so `anthropic-team` has to be renamed.

The corrected body keeps the single-geo list and shortens the key:

```json
{
  "data_residency": {
    "allowed_inference_geos": ["us"],
    "default_inference_geo": "us"
  },
  "tags": {"team": "platform"}
}
```